**Worked example: labeling vault and memory 403s in Python**

Several 403 responses that the Claude API sends to a `limited` cloud sandbox in Claude Managed Agents (beta, header `managed-agents-2026-04-01`) can be told apart by their opening words. This plain Python helper takes a status code and message text that your code has already captured and returns a label for the logs.

```python
R = "Requests sent from a sandbox with restricted network access are not allowed to "

PREFIXES_403 = [
    ("The organization that sent this request is not allowed from this sandbox.",
     "vault or vault credential: another organization owns the key"),
    (R + "set",
     "vault credential: refused for what it set in auth"),
    (R + "use this endpoint.",
     "vault or vault credential: create or update"),
    ("This credential's organization is not allowed from this sandbox or network.",
     "memory: another organization owns the key"),
    (R + "create, change or delete memory stores or memories.",
     "memory: request makes a change"),
]

def label(status, message):
    if status == 403:
        for prefix, cause in PREFIXES_403:
            if message.startswith(prefix):
                return cause
    return None
```

The status check comes first for a reason. The `use this endpoint.` wording arrives as 403 for requests that create or update a vault or vault credential, but it arrives as 400 for other restricted calls that fail with 400. Matching on text alone would mislabel those.

Ownership failures are worded differently by resource. Vault and vault credential requests get the message about "the organization that sent this request," while memory store, memory and memory version requests get the one about "this credential's organization."

The `set` prefix refers to the `auth` field of a vault credential request, spelled `Auth` in C# and Go. Whichever label is returned, the fix is to move the call out of the sandbox.